# Questions about where Claude for Manufacturing holds back

Anthropic's Claude for Manufacturing plugin is a reference implementation, not actively maintained. Several of its skills stop deliberately short of a final step.

**Will it decide whether to bid on a job?**
It will not. `customer-inquiry-intake` reads a request for quotation in whatever shape it came, from a spreadsheet to a phone photo of a marked-up print, and ties each extracted field to a file and page. It separates what was never stated from what was stated two different ways, tests the job against what the plant can build, and names the constraint if one fails. It then recommends bid or no-bid, leaving the choice to the user.

**Can a written description become a firm quote?**
Written specs with no drawing produce a budgetary estimate only.

**Does quoting alter an existing CAD model?**
When a new part is close to one already in production, the quoting chain saves that part's model as a new document and works there, so the original is untouched. A supplied 3D STEP file is read instead of being rebuilt.

**Does it contact suppliers and pick a winner?**
`supplier-quote-request` takes candidates from the approved supplier list and drafts one email for each, which the buyer sends. Its tracker chases suppliers who have gone quiet but never closes the event on them. Bids are put into one shape and compared side by side per quantity break, with a recommendation. The skill never awards. It records who decided and when, and the winning price passes into the quote as a sourced outside-processing line.

**Will it complete a whole 8D corrective action report?**
Of the eight steps, `root-cause-capa` drafts D1 through D5 and D7. D6 and D8 remain empty because something must actually have happened first.